**Python: turn a PDF at a URL into clean text for Claude**

*My contracts live at URLs. I assume I have to save each PDF to disk before extracting text for a Claude summary?*

Saving isn't necessary. Download the file with `requests.get(url)` and wrap the bytes in `BytesIO`, which lets `pypdf` read it from memory.

```python
from io import BytesIO
import re

import pypdf
import requests


def contract_text(url):
    response = requests.get(url)
    pdf_file = BytesIO(response.content)
    reader = pypdf.PdfReader(pdf_file)
    text = "\n".join([page.extract_text() for page in reader.pages])
    text = re.sub(r"\n\s*\d+\s*\n", "\n", text)
    text = re.sub(r"\s+", " ", text)
    return text
```

The pages are extracted and joined with newlines. The first substitution strips page numbers, and the second collapses extra whitespace into single spaces. Keep that order, since the page-number pattern matches on newlines that the second substitution replaces.